**I found a typo in a text file I already uploaded to the Claude Files API. Which call lets me overwrite it, or at least rename it?**

Neither operation exists. Once a file is uploaded to the Files API, its content can't be modified and its name can't be changed.

To correct the typo, fix the file locally, upload it as a new file, and delete the old one. The new upload gets its own unique `file_id`, so update whatever Messages requests referred to the previous ID. Removing the outdated version in the Python SDK looks like this, where `file_id` is the old file's ID:

```python
client.files.delete(file_id)
```

Check that you have the right ID first, because a deleted file can't be recovered.